Two worries keep a support team lead from tinkering with an automated assistant: he can't tell why last night's output was odd, and he fears that an unfinished edit will go live in the morning. Claude Managed Agents (beta), Anthropic's managed agent infrastructure on the Claude Platform, addresses both, according to an October 2026 article by Shahboz Ibragimov, a business development representative on Anthropic's Japan team.

When a run goes wrong, Ibragimov can open it in the Console and see each step the agent took. While he is trying out a change to an agent, the scheduled runs keep using the version that is deployed. As he put it, "a half-finished edit doesn't end up in tomorrow's run." Each change to an agent's instructions is also saved as a new version in a numbered history.